# On-call runbook: a Claude Managed Agents session will not take a new message

Use this when a user reports that input sent to a session has no effect or is rejected.

**Know the baseline.** A session that is `running` or `idle` normally accepts events at any time. They join a queue and are handled in the order sent, so a message submitted mid-run may simply be waiting its turn. Two situations narrow what the session accepts to settle events only.

**Case A: `stop_reason: requires_action`.** The session is waiting on the client. A `user.message` sent now comes back as a 400, except in a session that has async tools. Do not retry the message. Find the tool call that is still open and answer it:

- When the call's `evaluated_permission` is `ask`, send `user.tool_confirmation`.
- When the call targets a custom tool, send `user.custom_tool_result`.

If the client's logs show no open call, suspect a dropped connection. The event stream has no replay, so a client that disconnected while an `agent.tool_use`, `agent.mcp_tool_use` or `agent.custom_tool_use` was pending may reconnect and never resolve it, leaving the session idle and deadlocked. Fetch past events with `GET /v1/sessions/{id}/events` to locate the call, and file a fix so that the client does this on every connect and reconnect.

**Case B: `budget_reached`.** The session has paused at its budget. Sending more messages does not move it. It resumes when the budget is changed or removed. When setting a new amount, remember that the value is in cents: "500" means $5.